A changed attestation and a renewed attestation cannot be told apart by `activity_id` alone in an Open Cybersecurity Schema Framework (OCSF) 1.6.0 event, since `changed` and `renewed` share the value `3` (Update). To keep the distinction for an `org_security_control_attestation_updated` activity from the Anthropic Compliance API, carry the original `action` value over verbatim. The attribute that receives it is `unmapped.action`.